The `organization_id` query parameter of List Connector RBAC Roles (Claude Connectors API, beta, Claude Enterprise only) can produce two error codes. A value that is neither a UUID nor an `org_`-prefixed ID returns a 400. A 404 comes back when the organization is not a child of the key's parent, when the Connectors API is not available in that organization, or when a key limited to its own organization passes a different organization's ID.